**Naming and describing a new plugin**

Grace is packaging her first set of commands for a forestry office and wants to call it "Field Reports!". She needs to know where the name goes and whether it will pass.

A plugin package for Claude for Government is built around a manifest at `.claude-plugin/plugin.json`. The manifest is a JSON object saved as UTF-8 without a byte-order mark. `name` and `version` are required, and a short `description` should be added. The `name` becomes the plugin's identity everywhere it appears. It uses lowercase letters, digits, hyphens and underscores, runs up to 64 characters, and starts with a letter or digit. "Field Reports!" breaks those rules with its capitals, space and exclamation mark, so Grace writes:

```json
{"name": "field-reports", "version": "1.0.0", "description": "Commands for field reports"}
```